**Q: What's a sound way to estimate our bill on Claude Sonnet 5.6? We process scanned receipts on Claude Haiku 4.5 today.**

Measure it. Run a few whole Messages API requests on Claude Sonnet 5.6 and compare their token usage with what you see now. That step applies to every starting model.

Claude Haiku 4.5 belongs to a group with extra work, along with Claude Sonnet 4.6, Claude Sonnet 4.5, and Claude Sonnet 4. Coming from any of those four, budget for more text and image tokens, which matters for a pipeline built on receipt images. Update any code that rescales image coordinates, such as a routine that maps positions back onto the original scan. If you have a Priority Tier commitment, plan your capacity without Priority Tier.